**We want to automate every Claude Tag Bundle edit and stop using the claude.ai UI. Is that realistic?**

Only in part. A Bundle's contents are five things: instructions, repositories, plugins, credentials, and domain entries. For some Bundles, those contents can be changed only in claude.ai and not through the Claude Tag API, which is in beta and limited to Claude Enterprise organizations.

Three groups fall outside your automation: the on-call Bundle (`400` with `bundle_on_call`), Bundles with an unsupported attachment such as a project (`400` with `bundle_attachment_not_supported`, although their credentials can be deleted), and Bundles that Claude Tag manages for itself (`404`). For these, ask someone who can change Bundles in claude.ai, such as an organization owner or a Claude Tag admin.